**Comparison: the BSD 2-Clause License and the GNU GPL version 3 in anthropics/skills**

The third-party notices of the GitHub repository anthropics/skills reproduce both licenses. The BSD 2-Clause License covers two imageio components. The GNU General Public License v3.0 covers FFmpeg 7.0.2, copyright 2000-2024 the FFmpeg developers, whose source code the notices place at https://ffmpeg.org/releases/ffmpeg-7.0.2.tar.xz.

**Duties of a redistributor.** The BSD license sets two conditions. Source redistributions retain the copyright notice, the conditions and the disclaimer, and binary redistributions reproduce them in documentation and/or other accompanying materials. The GPL preamble says that someone distributing copies, gratis or for a fee, must pass on the freedoms they received, make sure recipients receive or can get the source code, and show them the terms so they know their rights.

**Modified versions.** BSD permits use and redistribution "with or without modification" under the same two conditions. The GPL preamble says modified versions must be marked as changed, so that their problems are not wrongly attributed to authors of previous versions.

**Warranty.** BSD software comes "AS IS", with express and implied warranties disclaimed, merchantability and fitness for a particular purpose among them. It excludes liability for direct, indirect, incidental, special, exemplary or consequential damages, even where the possibility was advised. The GPL preamble states that there is no warranty, for the developers' and authors' protection.

**Mechanism.** The GPL preamble describes two steps by which developers protect users' rights: they assert copyright on the software, then offer the license as legal permission to copy, distribute and/or modify it.